**`cache_control` breakpoints on a thread's create request**

A `cache_control` breakpoint marks a block for prompt caching. On a message thread (Claude API beta, header `message-threads-2026-08-12`), the create request is the first request, carrying the full conversation and `"thread": {"type": "create"}`. Breakpoints in it stay effective on all later turns when they sit on `tools`, on `system`, or on a message block before the last one. After sending a breakpoint, you can neither move nor remove it, since a continue request can't send an earlier message again.